A team new to skills has two starting points. The lower-lift route is to browse a registry such as skills.sh for skills that fit its stack, Anthropic's official front-end design skill among them. The other route is to encode a task it repeats, such as building a front-end page that sits behind authentication and borrows a shared header, recording the layout, the pieces to reuse, the references and the way data fetching works. Both recommendations come from Andrew Qu, Chief of Software at Vercel.